**Logging a Claude Code hook's input while still passing it on**

A Claude Code hook receives JSON about its triggering event on stdin, so a debugging wrapper has to record details from that input and also hand it to the real command. Anthropic's article on configuring hooks does this in three steps. The wrapper stores stdin, appends a line with the timestamp, event name and tool name to `~/.claude/hooks.log` (held in `$LOG`), and forwards the stored input to the tool named in its first argument:

```bash
INPUT=$(cat)
```

```bash
echo "=== $(date) | $EVENT | $TOOL ===" >> "$LOG"

echo "$INPUT" | "$1"
```

The example script that holds these lines is log-wrapper.sh.